**I've just taken over our Slack admin duties and we're on Claude Enterprise. Someone mentioned an API for Claude Tag. What can it actually touch?**

The Claude Tag API gives you endpoints for Claude Tag settings at two levels in Slack: individual channels and whole workspaces. With those endpoints, a Claude Enterprise organization can both read the current settings and change them, working from its own systems. So a script of yours could look up how Claude Tag is configured for a particular channel, and it could also update that configuration. Keep in mind that Anthropic released these endpoints in beta when it announced them on October 23, 2026.